# From Present Use to Forecast: A Timeline of AI Agent Adoption

This timeline arranges findings from the 2026 State of AI Agents Report, based on a survey by Anthropic and the research firm Material and summarized in an Anthropic article of December 9, 2025.

**At the time of the survey**

- Coding was the leading area of adoption. Nearly 90% of organizations had AI assisting with development, and 86% had agents deployed for production code.
- Agents handled multi-stage workflows at 57% of organizations, with 16% running cross-functional processes that cross multiple teams.
- Outside engineering, two of the highest-impact use cases were data analysis and report generation (60%) and internal process automation (48%).

**Planned for the year ahead**

- Over the next year, 56% of organizations planned to implement agents for research and reporting.
- For 2026, 81% intended to tackle more complex use cases. That included 39% developing agents for multi-step processes and 29% deploying them on cross-functional projects.

**As the technology matures**

The last stage is Anthropic's forecast rather than a survey result. Anthropic described coding as the proving ground for AI agents and said it was "just the beginning." It pointed to agents expanding into research, customer service, financial planning and supply chain operations, and predicted that "the organizations that build expertise now will capture disproportionate value as the technology matures."